**Q: My lesson mixes reading, vocabulary and writing. Can the below-level version drop one of those?**

Not under Rule R2 (standard and strand scope preservation) of the English language arts (ELA) reference in Anthropic's `k12-lesson-differentiation` skill. R2 requires every tier to address the original standard and keeps every learning component in play across all tiers. The reference notes that ELA lessons commonly interweave several literacy strands, namely reading comprehension, vocabulary and writing, within one lesson, and that differentiation must address each strand present. For below-level students the instruction to Claude is to scaffold a strand, meaning add supports for it, rather than remove it.